**`tasks/input_response` in MCP SEP-2322**

`tasks/input_response` is the method a Model Context Protocol client calls to give a task the input it is waiting for. SEP-2322 (Multi Round-Trip Requests, Final, created 2026-02-03) places it last in a sequence for the persistent, Tasks-based workflow. When `tasks/get` shows `input_required`, the client MUST call `tasks/result` to fetch the input requests. It SHOULD then construct their results and send them with this method. The current specification governs if the protocol has since changed.

```json
{
  "jsonrpc": "2.0",
  "id": 4,
  "method": "tasks/input_response",
  "params": {
    "inputResponses": {
      "echo_input": {
        "action": "accept",
        "content": {
          "input": "Hello World!"
        }
      }
    },
    "_meta": {
      "io.modelcontextprotocol/related-task": {
        "taskId": "echo_dc792e24-01b5-4c0a-abcb-0559848ca3c5"
      }
    }
  }
}
```